**Creating a `wag` credential over HTTP**

A `wag` credential is the vault credential for workload authorization grants (beta) in self-hosted Claude Managed Agents. It is created with a `POST` to `/v1/vaults/{vault_id}/credentials` on your server. Under single sign-on, `Authorization: Bearer <token>` takes the place of the `x-api-key` header.

```bash
curl -sS --fail-with-body "$ANTHROPIC_BASE_URL/v1/vaults/vlt_011CZkZDLs7fYzm3hXhGLUvx/credentials" \
  -H "x-api-key: $ANTHROPIC_API_KEY" \
  -H "anthropic-version: 2026-10-21" \
  -H "anthropic-beta: managed-agents-2026-04-01,self-hosted-2026-12-01" \
  -H "content-type: application/json" \
  -d '{
    "display_name": "Tickets",
    "auth": {
      "type": "wag",
      "mcp_server_url": "https://mcp.example.com/tickets",
      "scope": "tickets:read"
    }
  }'
```